**Before a critical decision based on what Claude found online**

When an important choice rests on something Claude reported from the internet, authoritative sources are what the user should turn to, and the sources cited in the answer should be compared with one another to see the whole picture. That advice stands even though Claude aims to be accurate. It is part of the guidance for web search, the feature of the Claude apps through which models like Sonnet 5.5 and Opus 4.8 ground answers in live content and cite where it came from.